An endpoint engineer at a car dealership group ships every app version through her MDM (mobile device management) tool on a monthly schedule, but Claude Desktop keeps moving ahead to newer builds by itself.

She needs `disableAutoUpdates`, a Boolean system policy for Team or Enterprise plans that disables automatic updates and defaults to false. It is meant to be set when the MDM manages Claude Desktop versions, as hers does. On Windows, with the registry key already created:

```powershell
Set-ItemProperty -Path "HKLM:\SOFTWARE\Policies\Claude" -Name "disableAutoUpdates" -Value 1 -Type DWord
```

An administrator who installs the app once and wants no further upkeep does the opposite and leaves the key unset, which lets Claude Desktop self-update after a one-time provisioned install. On the Enterprise plan the control is also in Organization settings (beta, Claude Desktop 4.29.0 or later), though a matching policy on the computer wins.